**Deactivate** in the Claude government organization admin portal does not remove data from a user's devices. It signs the account out everywhere, refuses sign-in and releases the seat, while the user's Claude Desktop conversations and projects stay on the devices they used. Removing that data is a separate step, and the Claude Desktop documentation describes it under Removing data.